Two developers at a veterinary scheduling company apply the same Terraform files from their laptops, and the resources land in different workspaces. Priya uses a login and picked no workspace when she signed in. Tom uses a Developer API key scoped to the clinic-tools workspace.

The Anthropic Terraform provider acts wherever the credential acts. A login uses the workspace picked at sign-in and falls back to the organization's default workspace otherwise. This holds unless the login's only OAuth scope is `org:admin`. A workspace-scoped Developer API key always acts in the workspace it's scoped to. Priya's run therefore went to the default workspace and Tom's went to clinic-tools.

Priya needs a login that acts in clinic-tools. On the Claude API, the pair can also add the optional `workspace_id` argument to the provider block, which makes a mismatched credential stop with an error.